**Q: I tried Claude Opus 5 on a few quick one-shot code edits and it felt about the same as the older model. Where is the improvement?**

Single-turn edits are among the easier coding tasks. Claude Opus 5 performs well on them, but the difference from prior models is smaller there, which matches what you saw.

The model is strongest on difficult coding work: features that span multiple files, larger refactors, and end-to-end feature work. To see what changed compared with Claude Opus 4.8, test Claude Opus 5 on a task of that kind, such as a refactor touching many modules or a feature built from start to finish.